**Running every Claude Code subagent on one model**

Subagents in Claude Code can have their model overridden at spawn time or in their agent definition. To make all of them use a single model regardless, version 2.1.257 introduced an environment variable that disregards both kinds of override and gives each subagent the `CLAUDE_CODE_SUBAGENT_MODEL` model (or the main model). The variable is named:

```
CLAUDE_CODE_SUBAGENT_MODEL_FORCE
```